**Re-added domains and one-character errors in Claude SSO setup**

An administrator publishes a TXT record for Claude single sign-on (SSO), then removes the domain and adds it back. The published string is now outdated, since every re-add creates a fresh verification value that has to go into DNS. One wrong character, a change of letter case, or a missing `anthropic-domain-verification-…=` prefix has the same effect: domain verification stays at Pending. Support is the next contact when the record is both correct and propagated and the status still has not changed.